**Q: I assumed the CoinMarketCap plugin in the Claude marketplace runs on CoinMarketCap itself. Is that right?**

That is right. The Claude marketplace listing for the plugin states that CoinMarketCap MCP, the name it uses for the integration, is powered by CoinMarketCap. The full sentence is "Powered by CoinMarketCap, the world's most-referenced cryptocurrency data platform." The phrase "most-referenced" is the listing's own description of CoinMarketCap. That sentence closes a description that covers real-time price quotes, global market metrics, technical analysis, crypto news, on-chain metrics and derivatives data.